**Off-white pages, charcoal text and green branding in Canopy**

Neither pure white nor pure black is used for the page and its main text: the background is #FAF9F6, a warm off-white, and the text is #2D3748, a rich charcoal, with #1A1F2E as the page background in the dark theme. On top of these sit #1B4332 (Forest Green; brand and nav bar), #52796F (Sage; secondary), #D4A373 (Amber; calls to action, active states, links) and #2D6A4F (Deep Teal; hover states). The palette belongs to Canopy, a JIRA-like app specified in `prompts/canopy/BUILD_PLAN.md` in the archived repository anthropics/riv2025-long-horizon-coding-agent-demo.